**We saved a standing role for Claude Tag in our intake channel, but half the people posting forget to tag @Claude. What catches those?**

The Triage requests recipe does. It adds a weekly rollup that also sweeps posts that never tagged Claude. A standing role is an instruction saved to the Slack channel's memory, and the example role for marketing intake is worded around tags: it begins `@Claude remember for this channel: when someone tags you on a request, answer it from the brand guidelines and the marketing process docs`. A role written like that covers requests where someone tags Claude. Pair it with the weekly rollup, so tagged requests get answered in their threads as they arrive and untagged posts are swept up in the rollup.